A back-end engineer at a ticketing startup is asked to fix a page that falls apart at one window width. Opening the markup, she finds only strings of short class names and no style rules to read.

Anthropic's article "Build responsive web layouts", published October 10, 2025, notes that CSS frameworks abstract away the underlying CSS, which can make debugging layout issues more difficult. A Tailwind layout is written with utility classes like these:

```html
<div class="grid grid-cols-1 lg:grid-cols-3 gap-4">
```

When such a layout breaks at a specific viewport width, the article says, understanding why requires translating the utility classes back to their underlying CSS properties and understanding how those properties interact. The engineer therefore has to work out which properties each class sets, then see how they combine at the failing width.